**Q: I put a prompt caching breakpoint on each new message in a Claude message thread. If I copy the conversation into a new thread, do the old breakpoints come along?**

That depends on how you copy it. Message threads are in beta on the Claude API, and a request with `thread` set can have at most 4 `cache_control` blocks. A thread started from the SDK helper's `thread.params` sends each message in the form you originally gave it, so breakpoints from earlier turns are included and count toward that limit. Trimming them to 4 or fewer is your job. With `thread.fork()`, the helper drops the earlier turns' breakpoints when it sends the fork's first turn, while your newest messages keep theirs.